To call germline variants for one sample and annotate them in the same run, pair the GATK HaplotypeCaller caller with the `snpeff` functional annotation tool through `--tools haplotypecaller,snpeff`. The remaining options name the samplesheet, the output directory, the GRCh38 genome and the `docker` profile:

```bash
nextflow run nf-core/sarek -r 3.7.1 -profile docker \
    --input samplesheet.csv --outdir results --genome GRCh38 \
    --tools haplotypecaller,snpeff
```

Anthropic's Bio-Research plugin lists this as the single-sample germline command for version 3.7.1 of nf-core/sarek.